**I can't find the option to let Claude Code skip the Entra broker and use the browser. Where is it?**

It's hidden until another switch is on. For an organization that manages Claude Code in the terminal from the Enterprise Admin Console and whose connection's sign-in flow is `broker`:

1. Go to **Organization settings > Products > Claude Code**.
2. Turn on **Allow sign-in from Claude Code in terminals and IDEs**.
3. Turn on **Allow Claude Code to sign in with the browser instead of the Entra broker**, which now appears.
4. Click **Save changes**.

Beforehand, add `http://127.0.0.1/gateway-sign-in/callback` (or its `localhost` form) to the Entra app registration and check consent and Conditional Access.